**Where a `post-session` hook cannot outlive its Claude Code runner**

Do not count on a running `post-session` hook surviving when a Claude Code self-hosted runner is force-exited in a container or under systemd; give it time through the grace period instead. With systemd, the default `KillMode=control-group` kills across the cgroup and takes the hook along. With containers, the exit of PID 1 ends the container, and PID 1 is the runner itself in the Kubernetes and Docker Compose recipes. These recipes deploy runners for self-hosted environments, a public beta on the Team and Enterprise plans.